**We run multi-agent sessions on Amazon Bedrock and I'm tracing who talks to whom. Which events show messages between agents and new child threads, and where are they written?**

Three events cover this in the beta Claude API for Managed Agents on Amazon Bedrock. An agent-to-agent message is recorded on both sides:

- `BetaManagedAgentsAgentThreadMessageReceivedEvent` is the delivery event, written to the target thread's input stream when the message arrives.
- `BetaManagedAgentsAgentThreadMessageSentEvent` is the observability event, emitted to the sender's output stream when the message is sent.

For new threads, `BetaManagedAgentsSessionThreadCreatedEvent` is emitted when a child thread is created. It is written to the parent thread's output stream, so clients observing the session see the child's creation.